A fifth-grade math teacher in Georgia knows the broad standard her students must meet on fractions, but several of them are stuck, and she wants to see the smaller pieces of skill that sit beneath it so she can find where they are falling behind.

Claude for Teachers, Anthropic's free offering for verified US K-12 educators, includes the Learning Commons connector. It lets Claude draw on academic standards in all 50 US states, Georgia included. It also goes below the level of the standards themselves, down to the smaller learning competencies under each one. Those competencies are the finer-grained pieces she is looking for, so with the Learning Commons connector Claude can draw on both her state's standard and the competencies beneath it.